# Design Note: Planning a Research Assistant on Claude Platform

**Status.** A prototype sends one question to the Claude API from a laptop and prints the answer. This note lists what to examine before moving it to a server.

**Conversation design.** Users will ask follow-up questions, so the service depends on the Messages API, the interface for sending messages to Claude. The core patterns to adopt are system prompts, multi-turn conversations, and handling of stop reasons, which tell the code why a response ended.

**Capabilities to survey.** Claude Platform offers more than a plain text exchange. Its Features overview lists every Claude capability, among them structured outputs, context management, and tools. We will read through the list before building anything custom, starting with those three entries.

**Authentication.** Four options are compared in the platform's Authentication guide: API keys, App Attest, Workload Identity Federation, and sign-in through the `ant` CLI. Developers will use CLI sign-in on their laptops, because it is the recommended route for local development:

```bash
ant auth login
```

Our CI jobs and server run with an identity provider, and Workload Identity Federation is the method intended for that setting. One detail matters on laptops: the SDK and CLI use the signed-in credentials automatically only when `ANTHROPIC_API_KEY` is not set, so each developer should check for a leftover value of that variable.